An IT administrator at an architecture firm, Derek, gets a ticket from a project lead: "I told Claude to stop asking before it updates tasks, and it keeps asking." The firm is on Claude's Team plan, and the lead has set that connector tool's permission to **Always allow** and switched the conversation's permission mode to **Auto**.

The repeated question comes from the organization's setting. On Team and Enterprise plans, Claude may still ask before using a connector tool that can make changes, even when the tool is at **Always allow** or the conversation is in **Auto**, unless an admin allows it. Updating a task is a change, so the lead's two personal settings may not remove the question on their own. Whether those prompts go away depends on an admin allowing it for the organization.